Every time a session begins, Ingrid's startup code copies her research lab's latest skills into place. The fresh skills are missing from that very session, so her colleagues have taken to starting the tool twice.

The TypeScript Claude Agent SDK solves this in the `SessionStart` hook's output. Setting `reloadSkills` re-scans the skill and command directories after SessionStart hooks complete, which makes skills installed by the hook available in the same session:

```typescript
return {
  hookSpecificOutput: {
    hookEventName: "SessionStart",
    reloadSkills: true,
  },
};
```

Ingrid returns this once her hook has finished installing the files. The `SessionStart` variant of `hookSpecificOutput` has four other optional fields that she can combine with the flag: the strings `additionalContext`, `initialUserMessage` and `sessionTitle`, and `watchPaths`, which is an array of strings.